**If I rename a Claude API user profile and don't include `access_type`, does the access type get reset?**

It doesn't. On the Update User Profile endpoint, `POST /v1/user_profiles/{user_profile_id}`, `access_type` is an optional body parameter, and omitting it leaves the stored access type unchanged. A request that carries only `name` therefore changes the name and nothing else.

When `access_type` is present in the body, it replaces the stored access type. The parameter's type is `UserProfileAccessType` or null, and in an example response the profile shows `"access_type": "application"`. To keep the current value, leave the field out of the request entirely.